A contributor adapting a lesson-planning skill for his school network needs to know how a science lesson's key terms, common wrong ideas and observation notes should be structured in the output file. The science mapping in the `k12-lesson-plan-creation` skill, part of Anthropic's anthropics/k12-teacher-skills repository, does not define those shapes itself. It says that three fields of `lesson.json`, the JSON file holding the lesson's content, follow the schema in `references/lesson-json.md`:

```
shared.vocabulary
shared.misconceptions
shared.look_fors
```

`shared.vocabulary` covers the terms the lesson introduces, `shared.misconceptions` covers anticipated student ideas, and `shared.look_fors` covers the student behaviors a teacher watches for during investigation. For the exact structure of each, the contributor should open `references/lesson-json.md`.